Anthropic's client-side compaction instruction for Claude Fable 5.1 is a prompt for applications that summarize long conversations themselves. It requests the summary inside `<summary></summary>` tags and lists six things to preserve:

1. Problems that arose and how they were handled.
2. Options raised, tried, or set aside, with the reasons.
3. Requests, decisions, agreements, preferences, constraints, and boundaries, stated exactly.
4. Where things currently stand.
5. Items still open, promised, or expected next.
6. Details that are hard to reconstruct, such as names, numbers, dates, exact wording, and links, kept exactly.